Tomás is writing an offboarding tool for a retail company. His loop starts from one retiring service account and walks through the workspaces on his list, and he has found two delete routes in the Claude API that look alike. He wonders whether he must call both.

One call is enough. The Remove Workspace From Service Account endpoint is a mirror of the workspace-side route, and both remove the same membership:

```
DELETE /v1/organizations/service_accounts/{service_account_id}/workspaces/{workspace_id}
DELETE /workspaces/{workspace_id}/service_accounts/{service_account_id}
```

The first is addressed from the service-account side, and the second from the workspace side. Because Tomás's code begins with the service account, the first form matches how his tool is organized. Calling it requires an OAuth access token with the `org:admin` scope; Admin API keys are not accepted.